The `period` argument of `anthropic_beta_effective_spend_limits`, a data source in the public beta Anthropic Terraform provider, is an optional List of String that restricts the report to the limit periods it names. If the argument is omitted, the data source returns one row per period that each member resolves a spend limit for. An empty list behaves differently from omission, because it matches nothing.

```hcl
data "anthropic_beta_effective_spend_limits" "monthly" {
  period = ["monthly"]
}
```